# Default value of `setting_sources` (Python Agent SDK)

`setting_sources` is the `ClaudeAgentOptions` option that selects which settings files the Python Agent SDK reads from disk. Left unset, it makes `query()` load user, project and local settings, matching what the Claude Code CLI does. One exception applies: the default differs when the `skills` option is set.

```python
import asyncio
from claude_agent_sdk import query, ClaudeAgentOptions


async def main():
    # setting_sources and skills unset: user, project, and local settings load
    async for message in query(prompt="Analyze this code", options=ClaudeAgentOptions()):
        print(message)


asyncio.run(main())
```